**Q: We give every customer project its own Claude workspace, and we're past 1,200 now. Can I tick them all individually on one OpenTelemetry destination?**

No. You can select at most 1,000 workspaces for one destination, the setting that points Claude API spans at your OTLP endpoint. Selecting is what you do with the **Selected** option (only those workspaces) and the **All except** option (everything but those).

To export from every workspace, choose **All**. It covers the whole organization, including the Default Workspace and workspaces created later. With admin credentials, the Python SDK call looks like this:

```python
client = anthropic.Anthropic()

destination = client.organization.telemetry_destinations.create(
    endpoint_url="https://gateway.example.com/otlp",
    headers={"authorization": "Bearer YOUR_OBSERVABILITY_API_KEY"},
    traces={"content_mode": "metadata_only"},
    workspaces={"type": "all"},
)
```

If only a few workspaces should stay out, pick **All except** and select those few.